**Is a one-liner like "clean up the backlog" enough of a prompt for a Claude Code cloud scheduled task? That's how I normally start a chat.**

It leaves too much unsaid. The prompt matters more than anything else in a cloud scheduled task (research preview, formerly a routine): Claude runs that saved text each time the task fires, and it works autonomously. Make the prompt self-contained, and spell out both what to do and what success looks like. A stronger version would be: "Read the issues opened since the last run, apply labels, assign owners based on the area of code referenced, then post a summary to Slack. The run succeeds when every new issue has a label and an owner."